**Code review checklist: callbacks and delegates in a Zoom Windows Meeting SDK capture app**

These questions draw on the Zoom plugin's guide to raw video capture and concern the objects that the SDK calls back into.

**Does the frame callback return quickly?** `onRawDataFrameReceived(YUVRawDataI420* data)` receives every raw video frame. It should do something fast, such as `frameQueue.push(data);`, and leave the work to another thread. RGB conversion, H.264 encoding or disk writes placed there may drop frames.

**Is the alpha mask checked before use?** The background-removal mask exists only while alpha channel mode is enabled. Code should read `data->GetAlphaBuffer()` and `data->GetAlphaBufferLen()`, use the mask only when `alphaBuffer != nullptr && alphaLen > 0`, and otherwise treat the frame as a normal one.

**Does the app notice when alpha mode changes?** It learns of this by implementing `IMeetingVideoCtrlEvent` and overriding `onVideoAlphaChannelStatusChanged(bool isAlphaModeOn)`.

**Is the right audio callback in use?** `IZoomSDKAudioRawDataDelegate` offers two. `onOneWayAudioRawDataReceived(AudioRawData* data_, uint32_t node_id)` gives one participant's audio at a time and leaves out people who joined by phone. `onMixedAudioRawDataReceived(AudioRawData* data_)` gives the combined audio heard in the meeting.

**Does anything delete the renderer delegate?** It should not. The SDK frees that delegate itself, so cleanup code only runs `videoHelper = nullptr;` and `videoDelegate = nullptr;`, with no `delete` on `videoDelegate`.